`storage_not_ready` marks a waiting period on Claude Platform. It accompanies a 503 error that Messages API requests to a workspace can receive while that workspace is switching to a customer-owned Amazon S3 bucket, a feature of Enterprise Frontier Safeguards (EFS, beta) that holds Sealed Safety Data in your own cloud account. The response is expected even when setup succeeded. Try the request again in a minute. For a workspace that had no bucket, the switch usually takes effect within 10 minutes but can run longer.